**Reserved marketplace names used from the wrong location**

Claude Code accepts the official and community marketplace names for catalogs sourced from `github.com/anthropics/` repositories. Suppose you add a marketplace named `claude-code-plugins`, an official name, from a repository somewhere else. Claude Code then stops loading it, and any plugins you installed from it stop loading too. The error reported in this situation is "Marketplace is registered from an untrusted source".